A credential doesn't have to be yours for a Claude Managed Agents (beta) sandbox to use it. Whatever credential a command supplies can be used against an allowed host, even one that an outsider concealed in a document or message the agent reads. Two rules for choosing hosts follow. Include none that you neither operate nor trust, and stay away from `*.` wildcards and from shared-hosting domains open to public publishing. Apply both to `allowed_hosts`.